# Shift handoff: one pod still `Terminating`

To the incoming administrator for our self-hosted Claude Managed Agents cluster on Kubernetes:

**Where things stand.** The suspect session ended before I got to it. Looking up its sandbox by session ID returned nothing, which is expected: the dispatcher, the component that starts sandboxes on Kubernetes, deletes a session's sandbox minutes after the session ends. I switched to the procedure for `Terminating` pods and listed pods with their nodes:

```bash
kubectl -n cma get pods -l anthropic.com/role=sandbox -o wide
```

**How I matched the pod.** I checked ownership before killing anything, because the kill command ends another session's work when it runs in that session's pod.

```bash
kubectl -n cma logs cma-sandbox-x7k2p -c fetch | grep "assigned session"
```

That printed nothing, and neither did a retry with `--previous` after `fetch`. A pod that still shows no ID counts as ours. We decided against copying files, knowing that `/workspace` can go with the pod, and I ran:

```bash
kubectl -n cma exec cma-sandbox-x7k2p -c worker -- \
  /bin/sh -c 'kill -KILL -1'
```

**What's open.** A fresh listing still shows `Terminating`, and the work item is force-stopped. Assume that the code can still be running. On a `Ready` node that lasts up to 6 minutes, but on a node that isn't `Ready` there is no limit. Please don't count on another delete, which doesn't always end the pod sooner, and don't use `--force`, which only hides it.

**Your decision.** If we can't wait, power off the node's machine first and delete the node only afterward. The node's other pods will end, their commands can run again, and every session on the node waits until it's repaired or deleted. When you list pods again, remember that a new pod can reuse the name.

Revoking and replacing credentials is the last step. After that, the regular procedure's force-stop and credential steps don't need repeating.